Tracing an edit in a memory store back to a particular Claude Managed Agents (beta) session is possible in the Claude Console session viewer, which only Developers and Admins can open. One tab shows each store's memories along with that session's changes. It also gives container paths for mounted files, repositories, and memory stores, the skills attached to the agents, and the files written to `/mnt/session/outputs`. That tab is Resources, in the Inspector side panel.